While writing help text for a used-car listing tool, a developer types "photos are permanently erased after three days." The tool uploads vehicle photos for Claude to describe and gives each one a three-day lifetime to keep storage use low.

The storage goal is met, but the sentence overstates what happens. Expiration in the Claude Files API, set with the `expires_in_seconds` form field at upload, is a lifecycle feature and not a guaranteed-deletion control. After the `expires_at` timestamp passes, the content can no longer be retrieved through the API and is released from the storage quota. The underlying content may still be retained for a limited period for safety review before permanent deletion, and the file's metadata remains visible for up to 30 days.

When a car sells on day one and its photos should go before the scheduled expiration, the tool calls `DELETE /v1/files/{file_id}`.